One customer is visibly at risk, with usage falling and three support tickets in the past month (Azurite Clinical Networks, A-3340). Another is a solid multi-year customer whose open question is expansion, not renewal (Glasswick Content Works, A-1908). A third is fairly new, small and quiet, leaving it unclear whether to renew, expand or spend the account executive's time elsewhere (Wireflint Data Systems, A-4477). The last looks excellent on paper with renewal 30 days out, yet has something to discover in its interaction notes (Pelledryn Data Sciences, A-2201). These four mock renewals make up the Account Intelligence Agent scenario in `anthropics/agent-sdk-workshop`.